The OAuth sign-in check for an MCP tunnel connector in Claude Enterprise asks two things of the member who runs it. The member signs in at the authorization server, which is the organization's identity provider, and then approves access. When both actions are finished, claude.ai shows the connector as connected, and that status is the result that marks a successful check. The member needs a device that can reach the authorization endpoint. Any other outcome calls for the sign-in troubleshooting entries.